An IT administrator at a publishing house curates a marketplace whose plugins do not all live in one repository. One entry points to a private GitHub repository owned by another team, and another points to a host that is not GitHub. Her dry-run report says the first was not found and leaves the second unchecked.

Both results follow from how Validate Plugin Marketplace Repository works. This Plugins API endpoint (`POST /v1/organizations/plugin_marketplaces/validate_repository`, Claude Enterprise organizations only) fetches plugin sources outside the marketplace from GitHub anonymously. A private source is therefore reported either as not found or as needing a GitHub sign-in. A source on any host other than GitHub is not fetched during validation at all; the report notes that it will be checked when the marketplace actually synchronizes into claude.ai.